To get Claude's full set of small-business skills, such as `/close-month` and `/plan-payroll`, start at Customize in Claude's left sidebar. From there the path runs through Plugins and then Discover, where choosing Small Business followed by Add installs the Small Business plugin. Claude asks you to connect your tools, and you do so at that point. This works in the Claude desktop app and in Claude on the web, provided the plan is Pro, Max, Ultra, Team or Enterprise.